**`http.request.method` and `http.route` on Anthropic SDK spans**

`http.request.method` and `http.route` are OpenTelemetry attributes that the Anthropic SDK sets at the moment it starts an `anthropic.<resources>.<method>` span. That pattern names the `CLIENT` spans for SDK methods that send requests, for example `anthropic.files.upload` or `anthropic.models.list`. Because both attributes exist from the start of the span, an OpenTelemetry sampler, which decides which spans are kept, can use them.